`claude.yml` in the anthropics/claude-code-action repository skips its Claude job on pull requests from forks, so mentioning `@claude` on such a pull request does nothing in that repository. Claude Code Action's contributing guide tells maintainers not to work around this by pushing the fork's commits to a branch in the repository. Its reason, addressed to the maintainer, is that "Claude then trusts them as yours."